A translation workbench logs every request body it sends to Claude Fable 5.1, with a digest of each. One day the Claude API drops a `thinking` block on replay. The engineer compares the failing request with the one before it: nothing previously sent has changed, the digests match, and the diagnosis names no pattern.

Preserved thinking checks that the conversation before a replayed block is unchanged, and when an app edits history the diagnosis normally carries a pattern word such as `reserialized`. A drop or a 400 on a pair of requests where nothing sent differs is a different case. It is not a bug in the harness, the app code that assembles requests. The engineer should report the request id to Anthropic instead of rewriting the storage code. This holds only when the diff truly shows no change and the digests agree.